**Q: School taught me to vary my vocabulary, so my Agent Skill alternates between "field," "box" and "input." Good style, right?**

For a Skill, it's the opposite. Anthropic's checklist asks for consistent terminology throughout, so choose one word, such as "field," and use it across `SKILL.md` and its reference files.

Two related writing items are worth checking in the same pass. Examples should be concrete rather than abstract, so show a real command instead of describing one. Workflows should have clear steps. This snippet does both:

```markdown
1. Run `python scripts/pdf_to_images.py form.pdf` to convert the PDF to images.
2. Analyze each page image to identify form fields.
```

You would write the `pdf_to_images.py` script yourself.